An amateur astronomy society runs a research helper on Claude Fable 5 that works through observation logs for hours. A volunteer has heard that two newer models appeared on one day and can't tell which identifier to put in the config file.

Both came from the September 1, 2026 launch. Claude Fable 5.1, with the ID `claude-fable-5-1`, succeeded Claude Fable 5 for long-running agentic coding, knowledge work, and research, so it is the society's upgrade path. Claude Mythos 5.1, with the ID `claude-mythos-5-1`, was launched for Project Glasswing participants, and the society isn't one.

The retention terms carried over. Like Claude Fable 5, Claude Fable 5.1 and Claude Mythos 5.1 require 30-day data retention, and neither is available under zero data retention unless Anthropic expressly authorizes it.